A ski resort is moving both of its assistants onto one model. The lift-status bot ran on Claude Sonnet 5.5 with a switch that turned off up-front reasoning. The snowmaking planner ran on Claude Opus 4.5 with a fixed token allowance for reasoning. Pointed at Claude Opus 5.6 (`claude-opus-5-6`), both Messages API calls fail with a 400 error.

Each bot sends a setting that Claude Opus 5.6 rejects: `thinking: {"type": "between_tools"}`, found in Claude Sonnet 5.5 code, and `thinking: {"type": "enabled", "budget_tokens": N}`, found in Claude Opus 4.6, 4.5 or 4.1 code. One replacement covers both. Use adaptive thinking and pick an effort level, the setting that controls how much the model thinks:

```json
{
  "model": "claude-opus-5-6",
  "max_tokens": 16000,
  "thinking": { "type": "adaptive" },
  "output_config": { "effort": "medium" },
  "messages": [{ "role": "user", "content": "..." }]
}
```

The lift bot can use `low` for less thinking, and the planner can start at `medium`.